The skill `devexpress-office-file-api-pdf` is part of the DevExpress Office & PDF File API plugin listed in the Claude marketplace. It is for building .NET applications with the DevExpress PDF Document API. That API works on PDF files programmatically: it creates, reads, edits, merges and signs them, and it extracts content from them.